**What to use for a support request about a scheduled task**

When a saved prompt that should run on a schedule misbehaves in Claude Desktop on third-party (3P), users can first read the latest run's status in the app, such as **Didn’t run** on the **Scheduled** page. If the problem turns into a support request, there is a dedicated place to look as well: the **Scheduled tasks** section of the diagnostic report.